A change of certificate authority (CA) on your forward proxy takes two rounds of work if your Claude Enterprise MCP tunnel images were built for that proxy. Each round consists of building the images, pinning their digests and applying the change. Round one happens ahead of the switch and uses the old and new certificates together. Round two follows the switch and uses the new certificate alone. The file that carries them is `forward-proxy-ca.crt`, which contains two CAs at no other time.